A developer looking for a function or option that registers a new skill from application code in the Claude Agent SDK will not find one, because no such API exists. The `skills` option on `query()` only selects which skills the main agent may invoke; it does not define them. To add a skill, write it to the filesystem so that the SDK can discover it through its setting sources. The required path pattern is `.claude/skills/<name>/SKILL.md`.